**Q: I assumed privacy mode is a general Claude setting that any plan in any country gets. True?**

That's mistaken. Privacy mode is part of Personal Finance in Claude, where it hides your balances. Personal Finance itself was in beta as of the December 18, 2026 changelog entry that announced privacy mode, and that beta is on the Pro, Max, and Ultra plans in the US. Getting privacy mode therefore depends on having Personal Finance, which means one of those three plans in the US. The changelog lists the account type as Individual.